A computer science student has defined a fact-checking helper for her class project and is hunting for the line of code where she should call it. She also expects its output to scroll past the way the main agent's does.

The Claude Agent SDK for Python splits these roles differently. She defines both kinds of agent, but she invokes only one. The main agent is defined through `ClaudeAgentOptions`; she invokes it with `client.query()`, and its output streams to her. A sub-agent, the helper kind, is defined through `AgentDefinition`. The main agent invokes it by calling the `Task(...)` tool, and it returns a single message to the main agent rather than streaming to her.

So her code keeps calling `client.query()`, with the fact-checker registered under `agents` and `"Task"` listed in `allowed_tools`. She talks to the main agent, and the sub-agents are its workers.